Anthropic's AI-native SDLC playbook advises starting by prompting each step of the software development lifecycle (SDLC) by hand. The end state is a loop in which each accepted artifact, meaning the output a stage commits to version control, fires the next gate. Humans remain accountable for every decision that requires judgment. Their attention concentrates at the gates, where they review what the agent flagged rather than starting each stage from scratch.